Credentials exported into a shell outrank `AWS_PROFILE` in that shell, and they eventually expire, at which point you export them again and restart the program. This workaround helps when the SDK client for Claude Managed Agents on Amazon Bedrock (beta) cannot obtain the IAM role's credentials. Try upgrading to the latest SDK before using it. If the upgrade doesn't help, run this AWS CLI version 2 command with your own profile name in place of `my-profile`:

```bash
eval "$(aws configure export-credentials --profile my-profile --format env)"
```